**All I have is a napkin sketch. Is that enough for Claude to work from?**

*No finished designs, just a hand-drawn idea for my bakery's loyalty card. Worth trying?*

Yes, a handwritten sketch is one of the starting points Claude can use. It turns ideas, handwritten sketches or brand documents into custom brand assets and QR codes, and it captures your preferred style across formats, so a card and a poster can share one look. Share an image of the drawing and explain what the card should contain. To have the result match an exact visual identity, upload your brand or style guidelines as well.